In a city-council agenda tracker, a spreadsheet formula divides each document's character count by 3.5 to guess how much input Claude will receive. A 14,000-character English agenda shows up as 4,000. The developer wonders whether the formula survives an upgrade to a newer model.

It depends on the model. The formula estimates tokens, the smallest individual units of a language model, and approximately 3.5 English characters per token applies to Claude models that predate the newer tokenizer. Claude 4.7 and later models and Claude Mythos Preview use that newer tokenizer, which splits the same text into approximately 30 percent more tokens. On them, the agenda would be nearer 5,200 tokens.

The ratio also varies by language, so it does not carry over to translated agendas. Token counting with the model the tracker plans to use gives the exact figure.